StockPilot's reorder-policy skill, part of Anthropic's `anthropics/cwc-workshops` materials, defines the target order quantity as 30 days of cover plus safety stock, minus the stock already on hand:

```
safety_stock = 1.5 × avg_daily_sales × lead_time_days
order_qty    = (avg_daily_sales × 30) + safety_stock − on_hand
```

Here `avg_daily_sales` is average units sold per day, `lead_time_days` is the chosen supplier's lead time, and `on_hand` is current stock. The result is then rounded up to a multiple of the supplier's `min_order_qty`.